`final_message()` in the Claude API Rust SDK does not require an event loop ahead of it. A program that needs only the complete message can skip reading events with `try_next()` and call the method directly on the stream. The request still uses `create_stream(params)`, with `accumulate()` before `.await` so that the stream builds the message.

```rust
let mut stream = client.messages().create_stream(params).accumulate().await?;
let message = stream.final_message().await?;
```